The Model Context Protocol (MCP) follows a client-server architecture. An MCP host, meaning an AI application such as Claude Code or Claude Desktop, establishes connections to one or more MCP servers, the programs that provide context. To do so, the host creates one MCP client for each server. Every MCP client then maintains a dedicated connection with the server that it corresponds to.